The Fast Mode Node proxy pattern, a Node.js backend that forwards synchronous transcription requests to Zoom Scribe, is recommended by the Zoom plugin's scribe skill for two situations. In the first, "the caller uploads a file to your backend and you forward it as multipart". In the second, "the caller already has a URL-accessible media file and you submit the JSON URL form". The example's `/transcribe` route covers both, choosing between them by testing `if (req.file)`.